**Self-test: five short questions on the Claude API, with answers**

1. Which feature lets Claude call tools from within code execution, and what does it save?
2. A request uses sandboxed code execution together with the web fetch tool. Is the code execution charged?
3. Which parameter chooses where inference runs?
4. An integration sets `output_format` for structured outputs. What is the newer location?
5. Does a bookmark to `console.anthropic.com` need replacing before it will work?

**Answers**

1. Programmatic tool calling. It reduces latency and token usage in multi-tool workflows. The beta opened on November 24, 2025, and no beta header was required as of February 17, 2026.
2. No. On February 17, 2026, code execution on the Claude API became free when used with web search or web fetch. Standalone use has its own pricing. The sandboxed execution improves model capability and token efficiency.
3. `inference_geo`, the data residency control introduced on February 5, 2026. For models released after February 1, 2026, US-only inference was available at 1.1x pricing.
4. `output_config.format`. The move came on January 29, 2026, when structured outputs (responses guaranteed to match a schema) left beta on the Claude API and stopped needing a beta header. Users of the beta were allowed to go on sending the header during the transition period.
5. No. The Claude Console moved to `platform.claude.com` on January 12, 2026, and the old address redirects there automatically.